**Q: If the token from a Claude Code self-hosted session verifies and names Dana as the creator, I can just treat the request as Dana being logged in, can't I?**

No. The JWT in `CLAUDE_CODE_SESSION_ACCESS_TOKEN` identifies the user or service identity that created the session, but it isn't equivalent to that creator logging in directly. It sits in an environment variable inside the session, so any code Claude runs, and any tool or MCP server the session starts, can read it and present it to your service.

A valid token proves that Anthropic issued it for a specific session that Dana created. It doesn't prove which process sent the request. Grant what one coding session should reach, not everything Dana can do. Self-hosted environments are in public beta on Team and Enterprise plans.